You don't need a new client library to run a Claude Managed Agents application against your own server. What you do need is an audit with three questions. Does the application call something that the server lacks, such as webhook notifications? Does it depend on something that is off until configured, such as the Files API? Does it assume hosted behavior that changes, such as the `rescheduling` session status? The SDK itself carries over because self-hosted Claude Managed Agents matches the hosted service's routes, event stream, and error format.